Requesters and paralegals can all screen NDAs identically in Claude Cowork when they work from one set of standards: the team's complete playbook checklist, the jurisdictions it has approved and the triggers for escalation. With that consistency, only agreements that need a lawyer go to counsel. The way to distribute those standards is to customize the Commercial Legal plugin's /review skill so that it carries them, then share it with your teammates.